**Q: UI5 Modernization plugin: which skill for CSP, which for bootstrap parameters?**

Use `/fix-csp-compliance` for CSP (Content Security Policy) compliance and `/fix-bootstrap-params` for bootstrap parameter updates. Both are part of the UI5 Modernization plugin's 19 specialized fix skills for SAPUI5 and OpenUI5 applications, which target specific UI5 linter rule categories and use the UI5 linter for detection and verification. CSP compliance is also among the areas covered by the plugin's full five-phase workflow, launched with `/modernize-ui5-app`, so `/fix-csp-compliance` is the command to invoke when you want a targeted fix for that area instead of the end-to-end run.